**Thumbs up/down feedback: what Anthropic stores and for how long**

The thumbs up/down button in Anthropic's commercial products sends feedback to Anthropic, and it causes the entire related conversation to be stored in Anthropic's secured back-end for up to 5 years. The stored record includes any content, custom styles, conversation preferences and model settings. Raw content from connectors such as Google Drive is left out of feedback data, though it may be included if it was directly copied into the conversation with Claude.